Runaway spending in a single agent run calls for a limit that actually ends the spending at a dollar figure. An advisory task budget cannot promise that, because it only steers the model's token use. Claude Managed Agents supplies the firm limit as a session budget. Teams should expect it to bound their losses and should not expect savings from it: cost per task is unchanged by having it in place, whereas the beta task budget does reduce that cost on models that support it.